Whether a marathon, half or Ironman goal is realistic in the time available is a question that Claude can address from an athlete's own numbers. The same data lets it show the split of training time between easy and hard, and set readiness, resting heart rate, sleep and heart rate variability (HRV) against that athlete's personal baseline. The Claude marketplace listing for the athletedata plugin names all of these uses.